**What does `requires_action` want from me in Claude Managed Agents?**

*My agent stalled halfway through a job, and the last event has a stop reason of `requires_action`. How do I find out what it's stuck on?*

Read `stop_reason.event_ids` on that event. It lists the tool calls still waiting on you.

Claude Managed Agents (beta) emits `session.status_idle` with `stop_reason.type` set to `requires_action` when a call remains unanswered and the session has nothing else to do. Typical causes are a custom tool call, which your own system runs and answers with `user.custom_tool_result`, and a confirmation request, which you answer with `user.tool_confirmation`. The session continues after every blocking call is resolved. In sessions with async tools, that ID list can be incomplete.